For a first-time approval of the Claude Console app in Claude Models on Google Cloud (Anthropic managed), an administrator with the **Service Settings** privilege works through the Google Admin console in order. Open **Security > Access and data control > API controls**, then click **Manage App Access**. Under **Configured apps**, choose **Configure new app**. After finding and clicking the app, set **Scope**, then **Access to Google data**, with **Continue** following each, and click **Finish** after a review. Finding the app means typing its client ID and clicking **Search**:

```text
713353885684-ipfv4m15r2hpjl35kb76napu1lghk3mc.apps.googleusercontent.com
```